A travel booking company calls Claude from a Python backend, a TypeScript web service and a Go worker. A dependency bot has opened major-version upgrades for all three, and the developer wants to know whether merging them changes which API version gets sent.

The upgraded clients have a new default. Claude API version `2026-10-21` was released on October 21, 2026, and these versions send it by default:

| Client | Version |
|---|---|
| Python SDK | 2.0.0 |
| TypeScript SDK | 1.0.0 |
| C# SDK | 13.0.0 |
| Go SDK | 2.0.0 |
| Java SDK | 3.0.0 |
| PHP SDK | 1.0.0 |
| Ruby SDK | 2.0.0 |
| `ant` CLI | 2.0.0 |

For this company, Python SDK 2.0.0, TypeScript SDK 1.0.0 and Go SDK 2.0.0 each default to `2026-10-21`. The guide "Migrating to API version 2026-10-21" shows how to upgrade, so the developer should work through it before merging.